# Design note: trust boundaries of the Claude apps gateway

## Position

The Claude apps gateway, which signs Claude Code CLI users in and relays their model requests, runs inside your network perimeter. Its design still treats each developer laptop as untrusted.

## What the design defends

Raw upstream keys stay off laptops, and developers hold short-lived JSON Web Tokens (JWTs) instead. The CLI signs in to the gateway with the RFC 8628 device grant, in which the developer enters a code on a verification page. That page accepts only same-origin POST requests and applies a per-IP rate limit, per RFC 8628 §5.1.

Between the gateway and your identity provider (IdP), the authorization-code exchange uses Proof Key for Code Exchange (PKCE) in the default configuration. An attacker who intercepts an IdP authorization code can't use it.

## What the design leaves to you

Two threats are out of scope because they concern infrastructure you operate.

**A compromised gateway host.** The host has the upstream credential, and it distributes managed settings to every connected developer. Control over the gateway's configuration is therefore comparable to control over your mobile device management (MDM) system. The CLI shows an approval dialog for shell-capable settings, which limits silent changes. It doesn't replace host security.

**A malicious OpenID Connect (OIDC) provider.** The gateway trusts id_tokens that the provider signs. A provider that turns malicious can assert any identity it likes.